Two revenue numbers are circulating at Noor's company, one from a finance report and one from a dashboard. As COO she worries about which will end up on the slide in front of the board.

Claude Cowork handles such conflicts by reconciling them, and Noor should still verify the result. In Claude Academy's board-deck example, the finance report on Drive showed $4.2M while the Looker dashboard showed $4.6M. Claude used $4.6M, because revenue from the Apex partnership closed after the report was finalized, and it noted the discrepancy in the data appendix.

Before the deck leaves her desk, Noor should open the appendix's revenue reconciliation tab, confirm that the figure Claude chose matches the system she treats as the source of truth, and spot-check the slide that cites it.